When a long job on an MCP (Model Context Protocol) server needs an answer from you at a bad moment, Claude Code lets you defer: press `Esc`, and later return through `/tasks`, the task's details and `Enter`. Deferring has two conditions. Your version must be v2.1.324 or newer, and Claude must not be set to wait for the result. The job is an MCP task, and the prompt that it opens is an elicitation dialog. If you have `/tasks` on screen when the question arrives, close it first or you won't see the prompt.